# Test plan: exercising billing without charging a real customer

**Scope.** An OAuth app that uses Linked billing, the beta Claude Platform OAuth feature that charges Claude API requests to a linked customer. Anthropic has limited this organization to billing customers, so every model request must bill a linked user profile, the record that stands for a customer.

**The constraint.** Test traffic is the operator's own usage. Customers may be billed only for usage that they direct, which is what they and their users cause in the product, never for testing, evaluations, or work for other customers. The Claude API can't check this, so the duty rests with the team.

**The approach.** While the app's status is **Testing**, bill a user profile linked to the organization that owns the app. Run these cases on the Messages API before the status changes.

| Case | Expected result |
| --- | --- |
| Bills a `passthrough` profile linked to our own organization, status Testing | Allowed |
| Same request under any other app status | `linked_billing_required` |
| Bills a profile whose `access_type` is `application` | `linked_billing_required` |
| Model request that bills no user profile | `linked_billing_required` |

**Out of scope.** Message Batches and Claude Managed Agents can't bill a customer, so this organization can't use them and they have no test cases. If the product needs Linked billing on an additional endpoint, file the request with Anthropic support.

**Open question.** The self-linked profile stops being billable once the app leaves Testing, and real customers can't carry test costs. Questions about the limit belong with Anthropic support, or with the organization's Anthropic account team if it has one.